AWS CloudTrail serves as the logging tool for Claude Platform on AWS, and its reach matches the path a request takes. Every request that goes through the AWS gateway can be captured. Claude Console requests that go straight to Anthropic can't be. Examples of the second kind are requests from Console pages marked **No** under **Through AWS gateway** in the list of available pages.